**Q: Which tools come with Verisk Underwriting Intelligence for Claude? Exact names, please.**

The Claude marketplace listing for the Verisk Underwriting Intelligence plugin shows five tools:

- `iso_losscost_activity_get`
- `iso_losscost_experienceindex_get`
- `iso_losscost_indications_get`
- `iso_visualizer_skill_include`
- `iso_premium_audit_advisory_get`

All five names begin with `iso_`. Three of them share the longer prefix `iso_losscost_`, followed by `activity`, `experienceindex` or `indications`. Four end in `_get`, and the exception is `iso_visualizer_skill_include`, which ends in `_include`. The remaining tool outside the `iso_losscost_` group is `iso_premium_audit_advisory_get`. These tools belong to a plugin that brings select Verisk underwriting content, insights, workflows and functionality into Claude for authorized customers.